A member's profile picture, device name, email address, and name are encrypted with Anthropic's key on Claude Enterprise, even after the organization adds a key of its own. Specific records that Anthropic is able to preserve in three narrow cases sit outside the organization's key too. Words typed into a search that places them in the request URL could also land in logs beyond its reach. These are exceptions to customer-managed encryption keys (CMEK), known as account data, preserved records, and search terms in request URLs.